A bundle in Claude Tag, Claude's agent in Slack, is a named set of connectors, repositories, domain entries, plugins, and instructions. Claude takes on everything in the set wherever the bundle applies. Admins with the Owner role or the Claude Tag Admin permission use bundles for two purposes: giving a group of channels the same access, and adding a connector to only some channels from the start.